**Why did the whole tool call show up at once?**

Receiving a strict tool's complete input in one piece when the call ends, with no parameter-by-parameter delivery before it, is normal Claude API streaming behavior for `strict: true` tools. Two kinds of request serve as examples: those with a JSON output format and those governed by Inference hooks. Other requests might behave this way too, and input can also arrive a parameter at a time, so write the client for either case.